A KMS key in another AWS account, in another region, or spanning multiple regions doesn't qualify for a Claude Platform on AWS workspace. The key has to be single-region and share both account and region with that workspace. It also needs a key policy that gives the service principal `aws-external-anthropic.amazonaws.com` access. Registration is closed to keys from Azure Key Vault and Google Cloud KMS, which leaves AWS KMS as the only provider for customer-managed encryption keys (CMEK) here.